L'Oréal's multi-agent architecture for analytics mitigates accuracy risks by routing specific query types to purpose-built agents, while Claude manages the overall workflow and synthesizes the results. According to Anthropic's "The Enterprise AI Transformation Guide for Retail," the system queries L'Oréal's Beauty Tech Data Platform in natural language while managing user identity and access controls.